Claude Fable 5.1 is where an edit made during a downgrade finally surfaces. Under preserved thinking on the Claude API, a harness may move a conversation to an older model and, on the same switch, re-render the prompt, change the tool list or strip `thinking` blocks. The downgraded request does not report that edit. It is reported only on the next turn that Claude Fable 5.1 serves, so the code responsible for the break may have run on an earlier request than the one that shows it.